**I'm going through old invoices and see a lower rate for Claude 3.5 Haiku. Did the price drop in December 2024, and was it only on Bedrock?**

The price did drop, and the cut covered every platform. On December 3, 2024, Anthropic lowered Claude 3.5 Haiku to $0.80 per million input tokens and $4 per million output tokens across the Anthropic API, Amazon Bedrock and Google Cloud's Vertex AI. Its stated aim was to make the model more accessible for a wide range of use cases. The faster, latency-optimized version powered by AWS Trainium2 in Amazon Bedrock had its own pricing: $1 per million input tokens and $5 per million output tokens.